A brewery's operations team iterates on cleaning procedures with Claude in claude.ai, and a developer wants a page that shows each procedure's drafts in order. Grouping by title seemed like the only way to connect the drafts.

The Compliance API offers a proper key. On a message from Get chat messages, `artifacts` lists versioned documents, such as code or Markdown, that the assistant generated or updated in that response. When a later assistant turn in the same chat revises one, the artifact's `id` (`claude_artifact_...`) stays the same and the revision gets a new `version_id` (`claude_artifact_version_...`). Since `chat_messages` is sorted by `created_at`, grouping in Python yields a draft history:

```python
history = {}
for msg in chat["chat_messages"]:
    for a in msg.get("artifacts") or []:
        history.setdefault(a["id"], []).append(a["version_id"])
```

Each `version_id` is what the artifact content endpoint takes. Access requires a Claude Enterprise organization.